**A summary, a listing, a verdict and some code**

A shopper asks in their own words and sees only your listings. A meeting participant receives a summary produced from instructions that you wrote. A buyer makes a purchase and sees "approved" or "declined." These three cases limit the output, the instructions, and both, in that order, so Claude Platform classifies the shopping assistant, the meeting recap and the fraud check as non-promptable offerings. A developer who asks for anything and receives the code Claude writes meets no such limit, and that coding assistant is a promptable offering.